**Q: I just registered an OpenTelemetry destination for my Claude organization and want to check that it's reachable. Is there a test call, and can I hit it in a loop while debugging?**

The Claude API has a Test a Telemetry Destination endpoint:

```
POST /v1/organizations/telemetry_destinations/{destination_id}/test
```

It sends one test span, named `anthropic.test`, to the destination with its registered headers. The span is sent once and without retries, and the endpoint reports the destination's answer. A tight loop is a bad idea: wait 10 seconds between tests of one destination, because a request that comes sooner may be answered with status 429. If you script repeated tests, put at least that pause between them.